If you want paragraphs from a current Claude model and your first instinct is to write "Do not use markdown in your response", describe the desired result in its place. Try "Your response should be composed of smoothly flowing prose paragraphs." The technique is to tell Claude what to do rather than what not to do, and it counts among the especially effective methods for controlling output formatting.